**"Content Policy Enforcement with Claude"**

"Content Policy Enforcement with Claude" is a Claude Cookbooks guide that turns a written content policy into rules a program can enforce. In its design, Claude has two jobs: it compiles the policy prose into validated JSON rules, and it extracts typed fields from each piece of content, both text and images. A deterministic rule engine then produces the verdict, with a full audit trail. The guide covers ad creatives, marketplace listings, and community content.